**We're on Amazon Bedrock and write PHP. I thought Claude Managed Agents wasn't supported there in the SDK. Am I out of date?**

You are, as of December 2026. The Anthropic PHP SDK (anthropic-sdk-php) added support for Claude Managed Agents on Amazon Bedrock in version 1.16.0, released on 2026-12-01. An installation older than 1.16.0 lacks that support, so check which version your project has and upgrade if it is behind. The same release added one error code, `storage_not_ready`, which is worth including if your application keeps a list of the error codes it handles.